# The Amplitude connector in Claude Tag

A connector in Claude Tag gives Claude access to an outside service. With the Amplitude connector, Claude can answer product-analytics questions in any channel where the connector is on: funnel and retention numbers, event segmentation, a user's recent activity, and cohort sizes. Claude connects with its own credential, held for the organization, and not with any person's credential.

An admin who selects **Amplitude** in the **Add a connector** dialog sees two routes under **How Claude authenticates**. **Paste an API key** is selected to start, and **Sign in to Amplitude as Claude** is the alternative. **Continue to Amplitude** opens the connect form for whichever route is selected.

The API key route uses a project API key and a secret key. Claude runs analytics queries, such as segmentation, funnels and retention, through Amplitude's Dashboard REST API, in either the US or the EU data center. This route should be paired with a plugin that covers Amplitude, added on the **Skills and plugins** tab, so that Claude knows how to call the REST API.

The sign-in route needs a dedicated Amplitude user. Claude reaches Amplitude through its hosted MCP server, `https://mcp.amplitude.com/mcp`, which serves the US data center only. The MCP tools work with charts, dashboards, cohorts and experiments, and they can create and edit content as well as read it. Claude acts with the signed-in user's roles and project access. Although the form calls this Amplitude's MCP connector, the result is still a connector that Claude holds for the organization.

A member's own Amplitude connector on claude.ai is a separate thing. It applies in one-to-one DMs. Claude can also use it in a channel for that member's own tasks, but only after the member allows it.